**I'm staring at an empty `SKILL.md` and have no idea where to begin writing a custom skill for Claude. What's step one?**

Set the file aside for a moment and write two things in plain language: the task in a single sentence, and what a good result looks like. Those two notes map directly onto the skill. The one-sentence summary becomes the skill's `description`, the field Claude reads to decide when the skill applies, and everything else you wrote turns into the instructions. If you'd prefer not to start from nothing, ask Claude to use the skill-creator skill to draft the skill with you, and then edit the draft it produces until it matches what you want.